Three kinds of Claude reply should stay out of a chat history in Rust: an empty one, a refused one, and one that was cut off in a tool call. Any other reply from the Claude API goes onto the existing params, followed by what the user says next. The beta `anthropic` SDK does both steps with `add_message`:

```rust
let params = params.add_message(message).add_message(MessageParam::user("Tell me more."));
let message = client.messages().create(&params).await?;
```